**Limiting the extra cost of async tools**

An agent that continues working during its tool calls can run up more runtime and token costs. In Claude Managed Agents (beta), that is a possible effect of enabling `async_tools` on a session. There is one moment to put a limit on it: session creation. A session created without a limit can't be given one afterward, so a developer who wants to cap spending includes a session budget in the creation request that turns async tools on.